An organization that has not set "Email updates from Anthropic" gets the default, which is on. For that reason, when the Claude Compliance API reports a change to this setting with `previous_value` equal to null, the earlier state should be read as unset and therefore on, not as off. The change is listed by `GET /v1/compliance/activities` in a `ClaudeOrganizationSettingsUpdated` activity, whose `updates` array holds an entry of type `email_updates_from_anthropic_enabled`.